**Viewing and adding email filters in Zoom Mail**

To see the email filters on a mailbox through the Zoom Mail API, send a `GET` request to the filters path; to add a new filter, send `POST` to that same path.

```
GET  https://api.zoom.us/v2/emails/mailboxes/{email}/settings/filters
POST https://api.zoom.us/v2/emails/mailboxes/{email}/settings/filters
```

Scope names are defined per operation, so the Zoom plugin's Mail reference (anthropics/knowledge-work-plugins) advises checking the Zoom API Hub operation page for exact scopes before implementation. The listing call carries the operation ID `list_email_filters`, and the creation call is `create_email_filter`.